Unreadable content strips attribution from a message delivered to a remote session, while oversized content does not. In Anthropic's Compliance API remote session messages, an unreadable `poll_event` loses its attribution entirely and shows null. Any other unreadable type keeps just its `type` and nulls the remaining fields, although one stored before 2026-08-17 UTC may show null as well. A message held back only for its size retains the full record. The field concerned in all of these cases is `delivery`.